**Q: I thought Anthropic runs web search on its side immediately, so the results should already be there by the time Claude asks for my custom function. Right?**

That doesn't hold when the two calls come together. If Claude calls web search and one of your client tools (tools that your own application executes) in the same group of parallel tool calls, the Claude API holds the search back. It returns `stop_reason: "tool_use"` without having run the search.

Suppose Claude requests a web search and your calendar function in one group. Run the calendar function and return its result in a `tool_result` block. The API then performs the web search while handling that next request. This case is separate from `pause_turn`, the stop reason for a long-running search turn that the API has paused.